**Worked example: errors after moving a Claude deployment to a new Foundry resource**

A team runs Claude Sonnet 5.6 in Microsoft Foundry, hosted on Azure, and wants the Files API, which only deployments hosted on Anthropic support. The migration procedure is to create a deployment of the other hosting version, pass its name in `model`, and delete the old deployment after traffic has moved. The team names the new deployment `sonnet-files` and places it in a new Foundry resource.

**First attempt: `Deployment not found`.** A developer edited only `model`. That would have been enough inside the same resource, where the endpoint URL and authentication stay unchanged. A new resource requires updating the endpoint and credentials too. For this error, and for `Model not found`, the checklist is:

- The model has been deployed.
- `model` (`Model` in C# and Go) is the deployment name. The default name is the model ID, such as `claude-sonnet-5-6`, but this team chose `sonnet-files`.
- The model or deployment is available in the Azure region in use.

**Second attempt: `Invalid API key`.** The endpoint now points at the new resource, but the application still sends the old key. The developer opens the Foundry portal, goes to **Build** > **Models**, selects the new deployment, and copies the key from its **Details** tab. A `401 Unauthorized` calls for the same check.

**Third attempt: success.** With the endpoint, key and deployment name all matching the new resource, the team shifts its traffic to `sonnet-files`. It deletes the Azure-hosted deployment only after that move is complete.